**I only swapped two steps in my Claude Code workflow script, but the relaunch reran almost everything, including agents that had finished. Shouldn't only the changed ones rerun?**

Replay doesn't work per agent in isolation. Claude Code replays a dynamic workflow run in the order its agents start, returning saved results for completed agents until it reaches the first one whose prompt differs from last time. That agent runs again, along with every agent after it, completed or not. A prompt can differ because you edited the script or because an earlier agent returned something different.

Say the script started A, B, C, D and now starts A, C, B, D. The second agent is C where it used to be B, so A comes from cache while C, B, and D run again.